`client.messages.create` in the Anthropic Python SDK returns cited answers when the user message holds a document block with citations enabled. Citations are pointers to the passages that support Claude's claims. This Messages API call sends a plain text document to `claude-opus-5-6`, followed by a text block with the question:

```python
client = anthropic.Anthropic()

response = client.messages.create(
    model="claude-opus-5-6",
    max_tokens=1024,
    messages=[
        {
            "role": "user",
            "content": [
                {
                    "type": "document",
                    "source": {
                        "type": "text",
                        "media_type": "text/plain",
                        "data": "The grass is green. The sky is blue.",
                    },
                    "title": "My Document",
                    "context": "This is a trustworthy document.",
                    "citations": {"enabled": True},
                },
                {"type": "text", "text": "What color is the grass and sky?"},
            ],
        }
    ],
)
print(response)
```

The optional `title` and `context` fields are passed to the model but are not cited.